**How a denial looks, and other confirmed behavior**

A request blocked by policy ends quickly with `curl: (7)`; it neither hangs nor returns an HTTP 403. Processes in a sandbox cannot reach the ports of the gateway. Six worker routes, defined in `base.yaml`, are enough for a Claude Managed Agents session provided it uses no skills and no memory store. These results were confirmed on NVIDIA OpenShell 0.1.2 by an end-to-end run of openshell-policy, a reference in the claude-quickstarts repository.